Before Claude's tool input can be validated with Pydantic in Python, the project needs the libraries, a client and a model name. One command, `%pip install anthropic pydantic 'pydantic[email]'`, brings in the Anthropic SDK and Pydantic with its `email` extra. Four lines then prepare the rest:

```python
from anthropic import Anthropic
from pydantic import BaseModel, EmailStr, Field

client = Anthropic()
MODEL_NAME = "claude-opus-5-5"
```

Here `client` is the Claude API client, built with no arguments, and `MODEL_NAME` selects `claude-opus-5-5`. These lines form the first step of the Claude Cookbook's Pydantic tool use recipe, published April 12, 2024.